The seating-chart agent at a community theater won't start on the developer's desktop, because the SDK client can't pick up her IAM role's credentials. Her AWS profile is named `box-office`.

With Claude Managed Agents on Amazon Bedrock (beta), the first fix is upgrading to the latest SDK version. If the client still can't get the credentials, AWS CLI version 2 can load them from the profile into the shell, with the profile's name after `--profile`:

```bash
eval "$(aws configure export-credentials --profile box-office --format env)"
```

She then launches her program from that same shell. Two consequences follow. In that shell, the exported credentials take priority over `AWS_PROFILE`, so changing that variable won't switch identities. The credentials also expire, and when they do she has to run the command again and restart the program.